Monday's helpdesk queue at a university department holds an odd report. After the IT lead, Tomasz, rolled out a new Claude Desktop profile, staff on older installations were still offered Claude.ai sign-in, although he had chosen `3p` when he built the profile in Setup.

The cause is a version gap. Setup in Claude Desktop v4.16336.0 (2026-11-03) offered only the new `deploymentMode` key. Earlier versions read only `disableDeploymentModeChooser`, so a profile made in that Setup with `3p` still offers Claude.ai sign-in on them.

Tomasz keeps `deploymentMode` at `3p` and also sets `disableDeploymentModeChooser` to `true` in the same profile, which gives the earlier versions a key that they read. He leaves both keys in place until all devices are updated.